**Q: What security measures does the claude-code-action repo put on its own workflow jobs that call Claude?**

Workflow jobs in anthropics/claude-code-action that call Claude run with three protections, and its CLAUDE.md says to keep them when adding or editing a workflow.

The first is the egress-firewall runner, a GitHub-hosted runner that filters the job's outbound network traffic:

```yaml
runs-on: ubuntu-24.04-firewall
```

The second is a network allow list in `.github/egress-firewall.yaml`. It names the hosts those jobs may reach in addition to any that GitHub's firewall allows by default, and `mode: enforce` is the setting that makes the firewall block the rest.

The third is auto permission mode: every step that runs the Claude Code action passes `--permission-mode auto` in `claude_args`.